**Recipe360**

Recipe360 is a plugin listed in the Claude marketplace on claude.com. Its listing describes it in two sentences: "Your AI runs your data workflows the same way every time, on any model, with a record of every run. Your data stays on your computer." The listing therefore makes four claims for the plugin: data workflows run consistently, they do so on any model, each run is recorded, and the person's data remains on their own machine.